**Does `url` on a Claude Managed Agents `github_repository` resource accept a list? My migration touches an API repo and a client repo.**

Use one entry per repository instead. A session supports multiple repos, and each gets its own item in `resources` with the three required fields: `type`, `url` and `authorization_token` (a GitHub Personal Access Token with access to that repo). In the Python SDK:

```python
session = client.beta.sessions.create(
    agent=agent.id,
    environment_id=env_id,
    resources=[
        {
            "type": "github_repository",
            "url": "https://github.com/owner/api",
            "authorization_token": os.environ["GITHUB_TOKEN"],
        },
        {
            "type": "github_repository",
            "url": "https://github.com/owner/client",
            "authorization_token": os.environ["GITHUB_TOKEN"],
        },
    ],
)
```

List both repositories at creation, because changing the mounted repos later requires a new session.